# Design note: firewall rules for a fleet with mixed Claude Desktop versions on 3P

Some host requirements of Claude Desktop on third-party (3P) depend on the installed version. A perimeter firewall allowlist for a fleet in mid-upgrade has to cover the oldest and the newest devices together.

**Threshold 18.19841.0: crash and error reports.** Versions before this one send the reports to Sentry, at `sentry.io`, `*.sentry.io`, and `*.ingest.us.sentry.io`. Version 18.19841.0 and later send them to `claude.ai`. Keep the Sentry entries until the last device has updated. Blocking Sentry isn't an off switch for newer versions; `disableEssentialTelemetry` set to `true` is.

While that key is `false`, the essential telemetry group consists of `claude.ai` (crash and error reporting, performance timing) and seven performance timing hosts: `browser-intake-datadoghq.com`, `browser-intake-us3-datadoghq.com`, `browser-intake-us5-datadoghq.com`, `browser-intake-ap1-datadoghq.com`, `browser-intake-ap2-datadoghq.com`, `browser-intake-datadoghq.eu`, and `browser-intake-ddog-gov.com`.

**Threshold 20.3155.0: Drawings.** From this version, Drawings pull libraries, maps, and fonts from six sites, provided that the agent egress allowlist key `allowedEgressHosts` permits them: `cdnjs.cloudflare.com`, `cdn.jsdelivr.net`, `unpkg.com`, `esm.sh`, `fonts.googleapis.com`, and `fonts.gstatic.com`. The firewall has to let the same sites through.

**Threshold 20.3155.0: videos on slides.** When `artifactsEnabled` is `true`, playing a video requires `www.youtube-nocookie.com`, `player.vimeo.com`, `www.loom.com`, and `drive.google.com`, along with whatever hosts those sites deliver video from. This part of the allowlist can't be taken from Anthropic, which has no list of the delivery hosts because each site chooses its own.

An allowlist exported from the in-app **Egress** section is authoritative for the version that exported it. Entries for earlier versions, such as the Sentry hosts, are added on top of it.